**The `order` parameter**

`order` sets the sort direction, `asc` or `desc`, on List User Activity (`GET /v1/organizations/analytics/users`), a beta Claude API endpoint for Claude Enterprise organizations with a `read:analytics` key. It applies to the field named in `order_by`, or to the default sort field when `order_by` is omitted. The default is `asc` for the endpoint's sort column and `desc` when `order_by` names a metric, producing a top-N ranking. Sending `order` without `order_by` returns 400 if the request also has `group_by[]`.

```http
GET /v1/organizations/analytics/users?date=2026-03-02&order_by=chat_metrics.message_count&order=asc
```